**Three supervision styles in the legal-clinic plugin, compared**

Part 3 of the `/legal-clinic:cold-start-interview` skill, in Anthropic's legal-clinic plugin for law school clinics (GitHub repository anthropics/claude-for-legal), asks the professor how student work is reviewed before it goes out. The skill labels this its key design question and offers three styles.

| | Formal review queue | Configurable flags, informal review | Lighter-touch |
|---|---|---|---|
| What happens to output | Client-facing or court-bound work enters a queue | Triggers mark it "CHECK WITH [PROFESSOR] BEFORE SENDING" | It carries the standard AI-assisted label and verification prompts |
| Queue | Yes, the `supervisor-review-queue` skill turns on | None | None, and no additional review gates |
| How review happens | The professor reviews, then approves or edits before release | The student is responsible for checking in | The professor uses existing structure such as case rounds and one-on-ones |

Under the formal queue, every approval is logged. Under configurable flags, the example triggers are deadlines, sensitive topics and court filings. The lighter-touch style differs from both in that supervision happens outside the plugin.

The selection reaches `/supervisor-review-queue` and the flag-triggering logic across `/draft`, `/client-letter` and `/status`. According to the skill, "There's no right answer", because the fit depends on students' experience level, the caseload and how the professor already runs supervision. A professor who changes course can edit CLAUDE.md, the plugin's configuration file.

A follow-up question applies to two of the three styles. When the formal queue or configurable flags is chosen, the skill also records what should trigger a flag. Its suggestions are court filings, any deadline mention, and topics like domestic violence, immigration status or criminal exposure.